**After skipping a truncated response, do I start a fresh `user` message for the next async result?**

No. When you leave a response out of `messages`, for example because it was empty or `max_tokens` cut it off in the middle of a tool call, the `user` message you sent last is still the end of the conversation. The new result for your async tool call belongs in that same message.

The Claude API allows only one result per call in a message, so check what the message already holds. If it has nothing for this call, add the new `tool_result`, whether it's running (the work continues) or final. If a result for the call is already there, a second can't sit beside it, and the handling depends on which kind of block it is.